# Cookbook recipe: a first reply from Claude using only an IAM role

**Goal.** Send one message to `claude-opus-5-6` with the Anthropic Python SDK from Lambda, EC2, ECS or EKS. Authentication uses Workload Identity Federation (WIF), which exchanges an AWS-signed identity token for Claude API access.

**Ingredients.** You need outbound web identity federation enabled on the AWS account, a role allowed `sts:GetWebIdentityToken`, and an issuer, service account and federation rule in the Claude Console.

```python
import os

import anthropic
import boto3
from anthropic import WorkloadIdentityCredentials


def get_sts_web_identity_token() -> str:
    sts = boto3.client("sts", region_name="us-east-1")
    resp = sts.get_web_identity_token(
        Audience=["https://api.anthropic.com"],
        SigningAlgorithm="RS256",
        DurationSeconds=300,
    )
    return resp["WebIdentityToken"]


client = anthropic.Anthropic(
    credentials=WorkloadIdentityCredentials(
        identity_token_provider=get_sts_web_identity_token,
        federation_rule_id=os.environ["ANTHROPIC_FEDERATION_RULE_ID"],
        organization_id=os.environ["ANTHROPIC_ORGANIZATION_ID"],
        service_account_id=os.environ["ANTHROPIC_SERVICE_ACCOUNT_ID"],
        workspace_id=os.environ.get("ANTHROPIC_WORKSPACE_ID"),
    ),
)

message = client.messages.create(
    model="claude-opus-5-6",
    max_tokens=1024,
    messages=[{"role": "user", "content": "Hello from AWS"}],
)
print(next(block.text for block in message.content if block.type == "text"))
```

**Method.** The first function asks STS in `us-east-1` for an `RS256`-signed token with a 300-second duration and the Anthropic audience, then returns the string under `WebIdentityToken`. The AWS CLI version of this request takes identical values. The function itself goes into `identity_token_provider`. Three IDs are read by indexing `os.environ`, whereas the workspace ID comes from `os.environ.get`. The last line prints the first text block of the reply.

**Variations.** Other Anthropic SDKs give the identity-token option another name: `identityTokenProvider` in TypeScript, `identityProvider` in PHP, `IdentityTokenProvider` in C#, `option.WithFederationTokenProvider()` in Go, `IdentityTokenConfig` in Java and `.identity_token()` in Rust. Wherever the option takes a token provider, the SDK goes back to STS at every refresh.